**What would make self-hosted Claude Managed Agents 0.18.0 reject our upgraded database? We only tried one dynamic workflow and it failed, so I assume that doesn't count.**

It counts. Releases 0.18.0 and earlier refuse the database after either of two events:

- An agent started a dynamic workflow run, whether or not the run succeeded.
- All of your servers had the `skills.store` setting at the same time, even if you took it out afterward.

An old release that refuses the database leaves restoring your backup as the rollback method, which loses everything written since the backup started. Deployments that haven't had a dynamic workflow run yet can prevent the first one by setting `workflows.enabled` to `false`.